The Modernization Brief, which the `modernize-brief` command of the code-modernization plugin writes to `analysis/$system/MODERNIZATION_BRIEF.md`, opens with two parts. The Objective is one paragraph saying from what, to what, and why now. Target Architecture follows, with a Mermaid C4 Container diagram of the end state that names every service, data store and integration. After the diagram comes a table that maps each legacy component to its target component or components.